**Dropped MCPServers because the toolset already names the server**

*Cleaning up a Go call that uses the Claude API's MCP connector. `BetaMCPToolsetParam` has `MCPServerName`, so the `MCPServers` field looked redundant and I deleted it. Safe?*

Put it back. The MCP connector, which is in beta, needs two halves in the same `client.Beta.Messages.New` request. `MCPServers` defines the server, with its URL and name. The `BetaMCPToolsetParam` in `Tools` refers to that server by the same name. Keeping only one half leaves the request incomplete.

```go
Betas: []anthropic.AnthropicBeta{anthropic.AnthropicBetaMCPClient2025_11_20},
MCPServers: []anthropic.BetaRequestMCPServerURLDefinitionParam{
    {URL: "https://mcp.example.com/mcp", Name: "my-server"},
},
Tools: []anthropic.BetaToolUnionParam{
    {OfMCPToolset: &anthropic.BetaMCPToolsetParam{MCPServerName: "my-server"}},
},
```

These are fields of `anthropic.BetaMessageNewParams`, and `my-server` appears once in each half.